**How organizations get the transitional ZDR option**

The limited-time zero data retention (ZDR) option for Claude Fable 5.2, Claude Fable 5.1, and Claude Fable 5 reaches organizations in two ways. Anthropic or the organization's cloud provider contacts eligible organizations directly. An organization can also request consideration by using the form at https://claude.com/form/enterprise-frontier-safeguards. The option covers eligible customers' own internal business applications and is meant as a transition to Anthropic's Enterprise Frontier Safeguards (EFS).